Lost reasoning can go unnoticed because it doesn't always raise an error. Take an application that starts conversations on `claude-fable-5-2` and retries some turns on `claude-fable-5-1`. Each time it falls back, the earlier reasoning from Claude Fable 5.2 is dropped with no error, since Claude Fable 5.1, like most models, can't read it. That reasoning travels in thinking blocks. Anyone migrating to Claude Fable 5.2 with a router or fallback should therefore check which model switches preserve thinking blocks.